Practice documents shared during the ip-legal plugin's cold-start interview (anthropics/claude-for-legal) are the user's own materials, such as a portfolio list, a cease-and-desist template, an enforcement playbook or an open source policy. They feed five skills: /cd, /takedown, /oss, /portfolio and /clause. The interview explains that these skills reuse the user's templates, enforcement triggers and portfolio data directly instead of defaulting to generic forms.